The head of product at a small software firm notices that his developers now finish features faster than he can review them. Writing code is no longer what holds the team back; choosing which work deserves release is. He wonders whether anyone has discussed how a team should be run under those conditions.

Myrealtrip and AICX planned to take up that question at Code with Claude. Their session was to begin with a case study on airline refund fee calculation, covering the latency, consistency and testability problems that arose when a large language model handled the math. Its description said the session would then extend the same lens to teams and discuss what an AI-native operating model looks like "when the bottleneck is no longer writing code, but deciding what to ship." That second part concerns the constraint he faces: decisions about release, not the speed of coding.